To spot drift between its firewall records and what Claude permits, a payroll software vendor has someone retype the permitted ranges into a spreadsheet each month. A developer wants to pull them with code.

`GET /v1/organizations/ip_allowlist`, a beta endpoint of the Claude Admin API, returns the organization's IP allowlist. In the Python SDK:

```python
import anthropic

client = anthropic.Anthropic()
allowlist = client.beta.organization.ip_allowlist.retrieve()

for ip_range in allowlist.ip_ranges:
    print(ip_range)
print(allowlist.ip_ranges_version)
```

The response is an object whose `type` is `ip_allowlist`. Its `ip_ranges` field holds the ranges as strings, such as `"198.51.100.0/24"`, ready to compare with the firewall records. The `ip_ranges_version` string identifies this particular list, and a later write must send it back. The `enforcement` field gives the state of the allowlist. While the allowlist is on, the request must come from an address on the list.